**My script calls the Claude API telemetry destination test, gets HTTP 200 and marks the destination healthy. That's enough, right?**

No, the status code doesn't carry that information. The beta endpoint `POST /v1/organizations/telemetry_destinations/{destination_id}/test` responds with 200 both when the destination answered with a 2xx status and when it did not. A script that looks only at the HTTP status will call a broken destination healthy.

Parse the response body and read `result.type` instead. The value `success` means the test passed, and `failure` means it didn't, with the reason in `error`. Base your pass or fail decision on that field.